# Post-incident review: a bad first day after switching platforms

**Summary.** A support-drafting service moved its Messages API traffic to Claude Models on Google Cloud (Anthropic managed), the Google Cloud platform operated by Anthropic. Three problems appeared.

**1. Every Claude Opus 4.6 request failed.** The request builder added `speed: "fast"`, the parameter that turns on fast mode, to all calls. Claude Opus 4.6 answers that parameter with a 400 on this platform. An engineer proposed Claude Opus 5 as a substitute, but its fast mode exists only on the Claude API (Messages and Managed Agents). The route moved to Claude Opus 5.5, which accepts `speed: "fast"` on a plain Messages request without the `fast-mode-2026-02-01` beta flag. Claude Fable 5.2 and Claude Mythos 5.2 also have fast mode in Messages API requests here. Any other model is unconfirmed. Managed Agents on this platform is narrower, with fast mode on Claude Opus 5.5 alone.

**2. Tool-using requests returned a 400.** These requests carried `eager_input_streaming`. Fine-grained tool streaming is supported on the platform, and the prescribed response to a 400 on that field is to omit it. The team removed it.

**3. Inference was not US-only.** The team intended US inference and expected a workspace setting to provide it. The workspace's geo settings are read-only here, and requests without `inference_geo` use `"global"`. The value `"us"` has to be sent with each request, at 1.1x the price.

**Fields now added to the Claude Opus 5.5 request body:**

```json
{
  "speed": "fast",
  "inference_geo": "us"
}
```